**`StreamResponse<RawMessageStreamEvent>` and try-with-resources**

`StreamResponse<RawMessageStreamEvent>` wraps a streamed Claude API message on the synchronous client of the Anthropic Java SDK. The class lives in `com.anthropic.core.http`, and each element of its `stream()` is a `RawMessageStreamEvent` chunk. Open it in a try-with-resources block, as below, where `params` holds the message request. `IO.println` is JDK 25 style; on earlier Java versions, write `System.out.println`.

```java
import com.anthropic.core.http.StreamResponse;
import com.anthropic.models.messages.RawMessageStreamEvent;

try (StreamResponse<RawMessageStreamEvent> streamResponse = client.messages().createStreaming(params)) {
    streamResponse.stream().forEach(chunk -> IO.println(chunk));
}
```